`claude attach <id>` enters the full conversation of a Claude Code background session, and its exit keys changed in v2.1.198.

```bash
claude attach <id>
```

From that version, pressing `←` or typing `/exit` inside the attached session returned to agent view instead of exiting to the shell, while `Ctrl+Z` returned to the shell. Agent view is the research-preview screen that lists all background sessions.